**I'm guessing Satispay still needed its outside consultants to finish the code update program, even with Claude. Is that so?**

No. According to Anthropic's case study, Satispay completed its code update roadmap fast enough that an external consulting engagement brought in for the work was no longer needed. The team had set its goals for an 18-month horizon and, working with Claude, had them complete in 7 months. The case study presents this broader update program as the larger-scale version of a single result at Satispay: the upgrade of its core transaction service from Java 8 to Java 21, done in under four days against a four-week estimate.